"Call to undefined method" can appear in PHP code that builds Claude API messages once the SDK is upgraded to API version `2026-10-21`. It occurs where a message is created from an array or given its content through the general message class. The cure is to pick the role's class, for example `UserMessageParam`, which fills in `role` without being told:

```php
UserMessageParam::fromArray($data); // was MessageParam::fromArray($data)
```

The calls that trigger the error are `MessageParam::fromArray()` and `(new MessageParam())->withContent()`.